Moving a codebase off GitLab Feature Flags and onto a modern Unleash v8 server is the purpose of a dedicated Claude Code skill. Among the steps it performs is inventorying flags and strategies. The skill is named `migrate-gitlab-flags`, and it is included in Unleash Feature Flags, a plugin listed in the Claude marketplace.